**`resource_metadata` addresses in a `401`**

A `resource_metadata` address in an MCP server's `401` response is a place where that server must serve its RFC 9728 metadata, in addition to the well-known address. Neither location may redirect. For workload authorization grants from a self-hosted Claude Managed Agents deployment, the metadata sets `resource` to the URL that agents call, and its `authorization_servers` includes the authorization server's exact issuer URL.